Someone without a Quickchat account can create a free one, and someone who already has an account can sign in to Quickchat. One of these two steps happens at the first connection of a Claude marketplace plugin that builds a customer support AI Agent from a website. The plugin whose listing describes this first-connection step is Quickchat AI.